**A list of records inside one response, in Ruby**

*Hello! I'm building a little math trivia page and want Claude to give me several numbers, each with a value and maybe an explanation. How do I describe "a list of those" with structured outputs in the Ruby SDK?*

Write two classes. The first describes a single item, and the second uses it as an array element type. Both inherit from `Anthropic::BaseModel`.

```ruby
class FamousNumber < Anthropic::BaseModel
  required :value, Float
  optional :reason, String, doc: "why is this number mathematically significant?"
end

class Output < Anthropic::BaseModel
  required :numbers, Anthropic::ArrayOf[FamousNumber]
end
```

`FamousNumber` has a required `Float` called `value` and an optional `String` called `reason`, whose `doc:` text becomes the field's description. `Anthropic::ArrayOf[FamousNumber]` nests that model inside `Output`. Pass the outer class to `client.messages.create` with `output_config: { format: Output }`.